A corporate trainer records short videos with Zoom Clips and wants a page that lists them, shows viewer comments and offers downloads. His IT colleague separately needs to check how a clip transfer is progressing.

The trainer's page needs the classic OAuth scope `clips:read` ("View your clips information"), which the Zoom plugin's `classic-scopes.md` in anthropics/knowledge-work-plugins associates with five APIs: List all clips, Get a clip, Download a clip, List clip comments and Get collaborators of a clip. The colleague needs `clips:read:admin`. It carries the same description and the same five APIs, and adds one more, Transfer task status check. That extra API is the only difference between the two lists, so `clips:read` serves the trainer while the transfer check calls for the admin scope.